Markifact's Reddit Ads MCP is the tool described in Markifact's listing for Reddit Ads by Markifact, a plugin in the Claude marketplace. According to that listing, it builds campaigns, ad groups and ads in four formats: image, video, carousel and text. Markifact also states that every change waits for the user's approval.